# Troubleshooting context compaction in the Anthropic Python SDK

Compaction replaces a Claude conversation's history with a summary when token usage crosses a threshold. These entries reflect Claude Cookbook guidance from November 24, 2025, for SDK version 0.74.1 or later. Opus 4.6 users are advised to use server-side compaction instead.

## Automatic compaction fires while the conversation is still short

Check whether the `tool_runner` workflow uses a server-side web search tool. As of November 2025, `compaction_control` did not work optimally with server-side sampling loops. Cache tokens accumulate from loop to loop, and the trigger can respond to that cached content instead of the actual history.

The guidance was to avoid compaction for such workflows until the limitation is addressed. Server-side extended thinking is also listed as unsuitable. The feature performs best with client-side tools and regular tool use, including file operations, database queries and API calls.

## A manual chat loop reports fewer tokens than expected

In a chat application without tools, your code performs the threshold check, and the total should include cache tokens. Read all four fields from `response.usage`:

```python
usage = response.usage
total_input_tokens = (
    usage.input_tokens
    + (usage.cache_creation_input_tokens or 0)
    + (usage.cache_read_input_tokens or 0)
)
total_tokens = total_input_tokens + usage.output_tokens
```

Compare `total_tokens`, not `input_tokens` alone, with your threshold.

## Details are missing after a compaction

Some loss is inherent in any summary. Three measures reduce the harm:

1. Write a custom summary prompt that lists the information to preserve. With the tool runner, pass it as `summary_prompt` inside `compaction_control`.
2. Raise the threshold (`context_token_threshold` for the tool runner) when the task needs extensive historical context.
3. Split the task into modular phases, each of which can work from a summary rather than raw details.